A wedding-photo sorting service runs several agent threads at once, and its developer estimates runtime charges by adding up every thread's working time. The estimate comes out too high whenever the threads overlap.

Claude Managed Agents (beta on the Claude API and Claude Platform on AWS) prices a session's runtime cost on `active_seconds` in the session's `usage` field. That number is the cumulative time during which at least one thread was running, and overlapping activity from concurrent threads counts once. If two threads run during the same 60 seconds, `usage.active_seconds` grows by 60.

The session's `stats` object also has a field named `active_seconds`, with a different meaning: it sums each thread's own active time, so the same overlap adds 120. For cost, read the figure under `usage`.